A spring promotion at an online plant shop has just ended. The founder wants the marketing coordinator to explain how it went and what to change first next time. He also wants a similar write-up every month from now on.

For this the coordinator can use `/performance-report`, a command in the Marketing plugin for Claude. It builds a marketing performance report with four elements: key metrics, trend analysis, wins and misses, and prioritized optimization recommendations. The wins and misses address how the promotion went. Because the recommendations are prioritized, they address what to change first.

```
/performance-report
```

Wrapping up a campaign is one intended use of the command. Preparing recurring reports, such as weekly or monthly ones, is another, so the same command serves the founder's monthly request.